**I'm new to this. I have someone's name and want their phone number before I reach out. Which part of the Lusha plugin in Claude handles that?**

That job belongs to `enrich-contact`, one of the components of the Lusha plugin in the Claude marketplace. It looks up a person and returns their verified phone numbers, their email and context about their company. You can phrase the request plainly: Lusha's listing says that `enrich-contact` is meant for messages such as "look up [name]", "get me the contact info for [person]" or "find [name]'s phone number". The plugin connects Claude to Lusha, a B2B database and sales intelligence platform.